Sofia volunteers as webmaster for a community theater. While setting up a search tool in Claude, she realizes that a former volunteer holds the login to Google's reporting dashboard for the site, and she wonders whether she must wait for it.

She can go ahead. For Rampify, the SEO and AI search visibility plugin in the Claude marketplace, connecting Google Search Console is optional. What the plugin does require is a Rampify account, free to start, with a site added. Once Sofia recovers the login and connects Search Console, Rampify gains three additions: indexing status, performance data and optimization suggestions. So she can add the theater's site now and start using the plugin, then make the Search Console connection later when she wants those three things.